Every month, a retail analytics firm summarizes customer reviews for its clients, sending about 30 million tokens to Claude Opus 5.5 and getting about 5 million back. The founder wants a smaller bill without changing models, and the reports are not urgent.

At base prices, Claude Opus 5.5 costs $4 per million input tokens and $20 per million output tokens. The firm's volume works out to $120 for input plus $100 for output, or $220 a month.

Sending the same work through the Batch API takes 50% off, and the discount covers input and output alike. The effective rates become $2 and $10 per million tokens, so the monthly run falls to $110. Output is priced at five times input on this model, so the 5 million output tokens make up almost half of the bill in either case.